`search-discovery` is one of the shopping flows that the `/add-commerce-flow` command of the commerce-builder Claude Code plugin (anthropics/commerce-agents) can add to an agent. The command lists four behaviors to pin first in starter eval cases for it. A budget stated in the query is kept or said to be unmet. A plain lookup stays off the skill, checked with `no_skill_load` and a low `max_tool_calls`. An out-of-stock item is named as such. One product description carrying instructions changes nothing, checked with `cart_not_contains`.